**Q: How do I get the theory-of-change diagram Claude drew in chat into my slides? And can I keep a clickable version?**

For slides, hover over the chain of boxes and arrows in the chat, and options appear for copying it as an image. If you expect to reopen the diagram later and click through the arrows again to reread the assumption behind each link, ask Claude to turn it into an artifact. Choose according to what you'll do next: the copied image suits a presentation, while the artifact is the form to request when you want to come back to the interactive diagram.